# How to start the Claude Computer Use Demo with an AWS profile

Computer use lets Claude request mouse, keyboard and screenshot actions through tool use. You can try it without building the supporting infrastructure yourself, because Anthropic publishes a reference implementation in the Anthropic quickstarts repository on GitHub. The steps below follow the setup taught in the Claude Academy course "Claude with Amazon Bedrock".

**1. Install a Docker runtime.** Any Docker runtime works; orbstack.dev is one option.

**2. Find your AWS profile name.** You need an AWS profile configured locally. Its name is in your AWS credentials file and is usually "default".

**3. Get the reference implementation.** It comes from the Anthropic quickstarts repository, which also holds the full setup guide.

**4. Start the container.** With those three prerequisites in place, a single `docker run` command launches it.

**5. Use the interface.** The Claude Computer Use Demo has two sides. The left side is a chat interface where you talk to Claude. The right side is a browser environment where Claude interacts with web pages and applications.

**Before you type a task,** read the warning in the chat panel: never give access to sensitive accounts or data. The reference implementation is meant for experimenting with Claude's computer use in a safe, contained environment, so pick tasks that respect that warning, such as browsing a public web page.